# How to Handle Arguments in a Claude Code Deploy Command

Claude Code slash commands receive positional arguments as `$1`, `$2` and so on. In Anthropic's claude-plugins-official repository, the plugin-dev plugin's command-development skill includes an advanced-workflows reference with three templates for handling them, each built around a deployment command.

**Supply defaults for missing arguments.** Declare the expected arguments with `argument-hint` and use shell-style default syntax in the command body. In the template below, an omitted environment becomes staging and an omitted version becomes latest.

```markdown
---
description: Deploy with optional version
argument-hint: [environment] [version]
---

Environment: ${1:-staging}
Version: ${2:-latest}
```

**Reject values that are not allowed.** Keep the permitted values in a list and test `$1` against it. When nothing matches, the command names the invalid value, lists the valid options and exits.

```markdown
valid_envs="dev staging production"
if ! echo "$valid_envs" | grep -w "$1" > /dev/null; then
  ERROR: Invalid environment '$1'
  Valid options: dev, staging, production
  Exit.
fi
```

**Expand shorthand.** A `case` statement turns short input into a full environment name. Both `d` and `dev` become development, `s` and `stg` become staging, and `p` and `prod` become production. The final `*)` branch leaves any other input unchanged.

```markdown
case "$1" in
  d|dev) ENV="development";;
  s|stg) ENV="staging";;
  p|prod) ENV="production";;
  *) ENV="$1";;
esac
```

These are three separate template commands, and their vocabularies differ in one place: the validation list contains `dev`, while the shorthand template expands `dev` to `development`. The last two templates also treat unrecognized input differently, since validation exits on it and transformation passes it along as `ENV`.